**Context needed to draft a demand letter in the litigation-legal plugin**

Drafting a demand letter with Anthropic's litigation-legal plugin takes three kinds of context. Related matters against the same counterparty, which may merit a cross-link, are found in `matters/_log.yaml`. House style and practice settings (seed-doc paths, insurance-tender timing, the materiality threshold for creating a matter) are in `CLAUDE.md`. The intake itself is `demand-letters/[slug]/intake.md`, and without it the work stops. All three sit under this directory:

```
~/.claude/plugins/config/claude-for-legal/litigation-legal/
```

The skill that reads them is `demand-draft`, from the claude-for-legal repository.